For a sailing club's chat assistant, members sometimes ask for temperatures in Celsius, sometimes in Fahrenheit, and often don't say. The Python developer wants to hand Claude Opus 5.6 a few sample calls but isn't sure where they belong in a Claude API request.

They belong inside the tool definition, in `input_examples`, a sibling of `name`, `description` and `input_schema`. The value is an array of example input objects, and every one must be valid according to `input_schema`. Here the third example leaves out `unit`, which is allowed because only `location` is required.

```python
tool = {
    "name": "get_weather",
    "description": "Get the current weather in a given location",
    "input_schema": {
        "type": "object",
        "properties": {
            "location": {"type": "string"},
            "unit": {"type": "string", "enum": ["celsius", "fahrenheit"]},
        },
        "required": ["location"],
    },
    "input_examples": [
        {"location": "San Francisco, CA", "unit": "fahrenheit"},
        {"location": "Tokyo, Japan", "unit": "celsius"},
        {"location": "New York, NY"},
    ],
}
```